**Runtime that grows after a failed turn**

Usage can keep climbing even though the agent's turn has already ended in an error or a refusal. In Claude Managed Agents (beta) with async tools enabled, stopping the agent doesn't end the runtime count, and a server-side pause of the remaining work doesn't reliably end it either. The cause is the scripts that the agent started for its tool calls: as long as those open scripts are working, session runtime is still being added.